**Q: Does the Rust MCP tutorial client boil Claude's reply down to a string before handing it back?**

Not at the request step. In the Rust version of the Model Context Protocol (MCP) "Build an MCP client" tutorial, `request_model` is the method that calls Anthropic's Messages API. After a successful HTTP status, it parses the body text with `serde_json::from_str` into a `MessagesResponse` and returns the reply's content blocks untouched:

```rust
let parsed: MessagesResponse =
    serde_json::from_str(&body).context("Unable to parse the Anthropic response")?;
Ok(parsed.content)
```

The return type is `Result<Vec<Value>>`, a list of JSON blocks. Collecting `text` blocks and gathering `tool_use` blocks (Claude's requests to run a tool) happens later, in `process_query`, which also appends the assistant's blocks to the history exactly as they arrived.